An existing integration that calls `/v1/organizations/cost_report` or `/v1/organizations/usage_report/messages` for a Claude Console organization is using supported endpoints, though they are legacy ones. Its maintainers can follow a migration path to the beta Usage and Cost Analytics API and gain more dimensions for grouping and filtering. Anyone building from scratch should choose that beta API from the start. The two older endpoints together are called the Usage and Cost API.